The script is already on the page, but Sana, a junior front-end developer at a language school, cannot tell what to call so that a student clicking a help button begins sharing the page with a tutor.

The zoom-cobrowse-sdk skill (partner-built Zoom plugin, anthropics/knowledge-work-plugins) shows the customer side of the Zoom Cobrowse SDK in three moves. The page calls `ZoomCobrowseSDK.init` with a settings object and a callback that receives `success`, `session` and `error`. It then fetches a customer JWT (`role: 1`) from the token server and passes it to the session's `start` method as `sdkToken`.

```javascript
let sessionRef = null;
const settings = { allowAgentAnnotation: true, allowCustomerAnnotation: true };

ZoomCobrowseSDK.init(settings, function({ success, session, error }) {
  if (success) {
    sessionRef = session;
  } else {
    console.error("SDK init failed:", error);
  }
});

document.getElementById("cobrowse-btn").addEventListener("click", async () => {
  const response = await fetch("https://YOUR_TOKEN_SERVICE_BASE_URL", {
    method: "POST",
    headers: { "Content-Type": "application/json" },
    body: JSON.stringify({
      role: 1,
      userId: "customer_" + Date.now(),
      userName: "Customer"
    })
  });
  const { token } = await response.json();
  sessionRef.start({ sdkToken: token });
});
```